`safeguards_storage` set to type `internal` through the Admin API makes a workspace leave Enterprise Frontier Safeguards (EFS, in beta). After the change takes effect, the workspace's new Sealed Safety Data goes to Anthropic-managed storage instead of the customer-owned bucket in your cloud account. The exception is a workspace that returns to Legacy Zero Data Retention (Legacy ZDR).